**Selecting a region for inference on Google Cloud**

Choosing a region for inference with Claude Desktop on 3P (third-party inference) on Google Cloud calls for Google Cloud's Agent Platform, the Google-managed service formerly named Vertex AI. The Anthropic-operated alternative offers no such choice: all of its workspaces show `global` as the default inference geography, and nobody can edit that value. This fixed setting belongs to Claude Models on Google Cloud (Anthropic managed).